An administrator granting a service only the API capabilities it uses on Claude Platform on AWS needs three things per capability: the names of the required actions, the ARNs that identify the resources, and ideally a sample policy to start from. Access on this platform is controlled through IAM, the AWS permission system, so Anthropic publishes all three in an IAM actions reference: `https://platform.claude.com/docs/en/api/claude-platform-on-aws-iam-actions.md`.